**Incident write-up: the webhook handler that waited for the session**

*System.* A Python service runs tools for a self-hosted environment in Claude Managed Agents. It keeps no always-on polling worker. A webhook registered for `session.status_run_started` wakes it, and on each verified delivery the service drains the environment's work queue and services every item it claims.

*Symptom.* Webhook deliveries timed out whenever a session had work to do.

*Cause.* The HTTP handler ended with `await drain()`. The `drain()` coroutine loops over the work poller and runs each claimed item, so the HTTP response waited on the session run. A session run outlives the webhook delivery timeout, which means an inline `await` cannot answer in time.

*Fix.* The handler now verifies the request, filters by event type, schedules the drain and returns at once:

```python
background = set()

async def handle(raw: bytes, headers: dict[str, str]) -> dict:
    event = client.beta.webhooks.unwrap(raw.decode(), headers=headers)
    if event.data.type != "session.status_run_started":
        return {"status": "ignored"}
    task = asyncio.create_task(drain())
    background.add(task)
    task.add_done_callback(background.discard)
    return {"status": "accepted"}
```

The call to `client.beta.webhooks.unwrap` verifies and parses the delivery. No signing key is visible in the code, because the `anthropic.AsyncAnthropic` client reads it from the `ANTHROPIC_WEBHOOK_SIGNING_KEY` environment variable. Events of any other type get `{"status": "ignored"}`, and the run-started event gets `{"status": "accepted"}`.

*Follow-up items.*

1. The `background` set holds a reference to the task. This is needed when the web framework might garbage-collect a task that nothing refers to.
2. The deployment must keep the process alive after the response is sent. The acknowledgement finishes the delivery, but the drain is still working and the process has to outlast it.